Restocking routes for a vending machine operator in San Diego are planned overnight by a Claude agent, and drivers need exactly one plan each morning. A missing plan idles the vans, and a second plan sends two drivers to one machine. The developer had penciled in 1:30 AM.

That slot is risky for a scheduled deployment, the beta Claude Managed Agents feature that starts sessions from a cron `expression` and a `timezone`. Schedules match the local wall clock literally. On a spring-forward day, a time that doesn't exist is never triggered, and on a fall-back day, a time that occurs twice fires twice.

When missed or duplicate executions are unacceptable, there are two fixes: use UTC, or schedule outside the 1–3 AM local window. Moving the job to 4:00 AM takes the second route:

```json
{"type": "cron", "expression": "0 4 * * *", "timezone": "America/Los_Angeles"}
```